An operations engineer, Hana, runs her Python agent on one machine and its browser in a separate container. The agent must attach product photos to a marketplace listing form. Her photos sit in `/task/uploads` beside the agent, but she mounted them at a different path inside the browser's container.

For the browser toolset (`browser_toolset_20260801`), the Anthropic Python SDK ships one file policy, the check that runs on `file_upload`: `BetaLocalFilePolicy`.

```py
from anthropic.tools.browser import BetaLocalFilePolicy

file_policy = BetaLocalFilePolicy(
    upload_roots=["/task/uploads"],
    download_dir="/task/downloads",
)
```

It judges paths on the machine that runs the SDK, not inside the browser's container. The upload roots, the directories that files may be uploaded from, must therefore be mounted at the same path in both places. Hana remounts the photos at `/task/uploads` in the container. A hosted browser cannot mount upload roots, so this arrangement does not apply to one.